**A command Claude runs gets an empty or wrong variable**

On macOS or Linux, a command in a Claude Desktop Code tab session may lack a value that `~/.zshrc` or `~/.bashrc` exports. Begin with a fresh session. If that fails, quit Desktop, reopen it, and open another session. When the value is present but incorrect, look for a second definition in a saved environment or the local environment editor, correct it, and begin a new session. The last remedy is putting the variable in a saved local environment and launching from there. Variables like `PATH`, `CLAUDE_CONFIG_DIR` or `API_TIMEOUT_MS` are exceptions to that last remedy, since each has separate setup steps.